**Finding the AWS IAM role behind a message in a Bedrock thread**

An AWS IAM role is recorded as the sender of the `user.message` event in Anthropic's example response for the beta List Session Thread Events endpoint of Claude Managed Agents on Amazon Bedrock. The role's `arn` there is `arn:aws:iam::111122223333:role/ExampleRole`, its `role_id` is `AROAEXAMPLEID`, and the `type` value `role_actor` marks the sender as a role. All three values sit in the event's `sent_by` object.